**Changing the page size when listing Message Batches**

Twenty items per page is what the Claude API uses when a request to list Message Batches does not specify a page size. A caller who wants smaller or larger pages from `GET /v1/messages/batches` can choose any size from `1` up to `1000`. The setting that controls this is the optional `limit` query parameter of List Message Batches. The largest page is requested like this:

```
GET /v1/messages/batches?limit=1000
```